Anthropic's Enterprise AI Transformation Guide recommends designing AI pilots that reveal possibilities beyond their immediate scope. It gives two illustrations. Legal teams that see marketing's success with content generation begin imagining contract automation applications, and finance envisions automated report generation when engineering demonstrates code review acceleration. The guide says this cross-pollination of ideas drives organic expansion beyond initial implementation plans.